Before rolling Claude Code out to three hundred engineers, Adaeze wants to write test cases for the traffic her company's LLM gateway will receive. She assumed every client would look alike, but her pilot users' requests differ from one another.

The way a developer connects to the gateway determines which model IDs, `anthropic-beta` values, and request fields Claude Code sends, and which defaults it applies. A gateway sees one of three client behaviors:

* **Amazon Bedrock or Agent Platform format**, selected by `CLAUDE_CODE_USE_BEDROCK=1` with `ANTHROPIC_BEDROCK_BASE_URL`, or `CLAUDE_CODE_USE_VERTEX=1` with `ANTHROPIC_VERTEX_BASE_URL`. Agent Platform is Google Cloud's Claude endpoint.
* **Anthropic Messages format**, selected by `ANTHROPIC_BASE_URL`.
* **Claude apps gateway sign-in**, where the developer signs in to Anthropic's self-hosted gateway.

Adaeze should ask each pilot user how they connected, then plan her tests around the behaviors her rollout will produce.